Ownership decides what to do when you need a design system's artifact link for `/design-sync` in Claude Code and can't get it from claude.ai/settings/design-systems. If it belongs to someone else, request the link from that person, and pass along the guide for moving from standalone Claude Design if the move hasn't happened. If it is yours, find out whether it can be moved and how, then retry. Both paths cover a design system that is absent from the settings or tagged **Standalone**.